A help desk technician has just pushed a policy meant to block users' own plugin code in Claude Code. His manager asks for proof that it took effect on a designer's laptop, and looking at the config file doesn't feel like proof.

The policy is the `allowManagedModsOnly` option in managed settings, and he can test it by trying to load a mod (a plugin that runs code inside Claude Code). On the designer's machine, he starts Claude Code with `--plugin-dir` and the path of a directory that contains a mod:

```bash
claude --plugin-dir ./first-mod
```

When the option is in force, the mod's hooks don't run. The transcript and the debug log both carry a message from the built-in guard that names the mod and `allowManagedModsOnly`. A missing message means he should check whether the policy is in force on that machine.